After leaving a curt review on a stranger's pull request in anthropics/claude-code-action, a senior engineer realized that she had misread the change and that her objection was wrong. She wondered what the project expected of her now.

The Code of Conduct of Claude Code Action, Anthropic's GitHub action for pull requests and issues, names her case among its examples of behavior that contributes to a positive environment: accepting responsibility for mistakes, apologizing to those affected, and learning from the experience. Four other examples sit beside it. They are demonstrating empathy and kindness toward other people; being respectful of differing opinions, viewpoints and experiences; giving and gracefully accepting constructive feedback; and focusing on what is best for the overall community, not just for individuals. Her next step was an apology to the pull request's author.